**Q: Our MCP server for Claude is meant for staff only. It uses OAuth and accepts any valid token from our identity provider. Is that enough?**

Not by itself. The identity provider is the service that manages your users' accounts, and many providers let anyone sign up. A valid access token tells your server who the person is, but that person may not work for you. A staff-only MCP server that uses OAuth must also check that each person belongs to a staff group. More generally, with OAuth your server's own code decides what each person is allowed to see or change, so those rules have to be written into the server alongside the token check.